Lena's team has used Claude Code for months and has built up instructions, custom commands, and notes on project conventions in the repository's `.claude/` folder. Lena also keeps personal ones in her home directory. Now she is writing a TypeScript agent for the same project and has begun copying all of that material into her program as strings.

The copying is unnecessary with the Claude Agent SDK. Skills, commands, and memory load automatically in the SDK, just as they do in Claude Code, and they come from two locations:

- the project's `.claude/` directory
- `~/.claude/`

What the team stored under the project's `.claude/` is picked up from there, and what sits in `~/.claude/` is picked up too. The Python version of the Agent SDK has this capability as well.